No action was needed for accounts on usage tier 1–4 rate limits to benefit from the added Claude API capacity of July 2025; the changes applied to them at once. That capacity came from two rate limit increases by Anthropic. The one dated July 24 covered Claude Opus 4, and the earlier one, dated July 17, covered Claude Sonnet 4.